**Q: I'm new to utilization review and was handed a stack of clinical notes. What does Anthropic's prior authorization skill actually pull out of notes like these?**

A: Step 3 of the Intake & Assessment subskill in the Prior Authorization Review skill (anthropics/healthcare) has Claude parse the clinical documentation into seven categories:

- **Chief complaint:** the primary reason for the service.
- **Diagnoses:** conditions, with severity.
- **Clinical findings:** labs, imaging and exam findings, with dates.
- **Prior treatments:** therapies tried, their dates and their outcomes.
- **Severity indicators:** symptoms, functional limitations and progression.
- **Medical history:** comorbidities and other relevant history.
- **Provider assessment:** the provider's clinical reasoning and justification.

Later, the medical necessity assessment searches this extracted data for evidence supporting each coverage criterion.